In Claude Tag, which brings Claude into workspace channels, proactivity is a per-channel setting. It controls how much initiative Claude takes, from only replying when tagged to acting on its own. The setting can be changed by asking Claude in the channel. There is one exception: if an admin has locked it, asking Claude does not change it.